**Variable names in TRES Finance export queries**

TRES Finance export parameters must be passed as GraphQL variables named exactly `exportName`, `exportFormat` and so on. The tres-report-create skill for Claude Code explains that the BFF, the server handling these queries, reads them from `info.variable_values` by name. Writing the values as inline literals, or renaming a variable to something like `$ef`, silently creates no report. A correctly named query looks like this:

```graphql
query($exportFormat: String!, $exportName: String!, $outputFormat: ReportOutputFormat) {
  loginHistoryExport(exportFormat: $exportFormat, exportName: $exportName, outputFormat: $outputFormat) {
    success
    reportId
  }
}
```